After her spreadsheet was rejected, an analyst at a grocery chain pasted its contents into the claude.ai message box, and the upload-screening server gave no verdict on them.

File checks (beta, Claude Enterprise, unavailable to some organizations) skip text that the app sends with the message. Pasted text, voice text, and plain text or code files that the app reads itself all travel this way; the last is usual in the unified Claude experience. Such text can be stored before the AI security server answers.

Only a prompt check can see it, so the developer keeps **Check prompts and tool calls** on. Even then, of a long text the prompt check might see only part, or nothing. When the app also uploads a copy of a text file, denying the copy might not stop the text.